**In the Spring AI Java MCP weather server config, `logging.pattern.console=` has nothing after the equals sign. Is that a typo? And what does it look like in YAML?**

The empty value is correct. The Spring AI Java Model Context Protocol (MCP) weather server, which is STDIO-based, uses two settings in `application.properties`:

```properties
spring.main.bannerMode=off
logging.pattern.console=
```

In `application.yml` the banner key is spelled `banner-mode`, and the console pattern again stays empty:

```yaml
logging:
  pattern:
    console:
spring:
  main:
    banner-mode: off
```

All available properties are listed under Server Configuration Properties in the Spring AI MCP Server Boot Starter reference. Remember that a STDIO-based MCP server must not write to stdout, since that corrupts its JSON-RPC messages.